The tracing dashboard at a language-learning app suddenly fills with thousands of entries after the weekly essay-grading job runs. That job sends all essays to the Claude API together as a Message Batch, and the team only wants traces for live chat traffic.

The entries are spans, the trace records that API tracing exports. The December 10, 2026 release notes stated that the Claude API emits `anthropic.messages.create` spans for the requests in a Message Batch when it processes them, and that a large batch can send many spans. If the telemetry destination is set to Full content, those spans also include the requests' prompts and replies, here the essays and their grades.

The switch works per batch. Send the batch's create request with a `traceparent` header that has the sampled flag off, and the spans for that batch are turned off.